**Permission rules that nobody local can widen**

Preventing an engineer, a project file or a command-line flag from loosening Claude Code's rules takes two settings together:

```json
{
  "permissions": { "disableBypassPermissionsMode": "disable" },
  "allowManagedPermissionRulesOnly": true
}
```

The rules they protect come in two lists. Entries such as `Read(.env*)` and `WebFetch` in `permissions.deny` keep secrets away from the agent's context and block network egress through tools. Entries such as `Bash(make test)` in `permissions.allow` approve routine safe commands in advance, so denials don't lead to prompt fatigue. All of this belongs to the regulated-enterprise managed settings example, deployed through MDM or the admin console and beyond engineers' override, in Anthropic's "The AI-native SDLC playbook".